October 8, 2026, is the dividing date for files that Claude gave users in claude.ai's unified Claude experience. Files given earlier than that can stay behind regardless of how their chat is deleted. Apart from those, nearly every file Claude gave the user goes when the chat goes, unless some other chat or project in the same organization is using it. Claude Enterprise organizations meet both exceptions when they call Delete chat in the Compliance API, so a successful chat delete does not prove that every such file is gone.